A medical prompt, a call summarizing prompt and a customer support bot prompt each get a walkthrough lesson in one Anthropic course. The sequence opens with "Prompting recap", continues with "Medical prompt walkthrough" and then "Prompt engineering process", and ends with "Call summarizing prompt walkthrough" followed by "Customer support bot prompt walkthrough". Together these five lessons make up "Real world prompting", which Anthropic publishes in its GitHub repository anthropics/courses.